`ga4-campaign-tagging-audit` is a skill in the Claude marketplace plugin Google Analytics Skills – Automations.app. It does two things: it audits existing URLs, and it drafts a consistent UTM scheme, meaning a convention for the campaign tags attached to links, for acquisition reporting in Google Analytics 4 (GA4). The skill is meant for attribution hygiene. Automatically changing active links is outside its intended use.